**Recipe: a scheduled Java job that runs a Claude Managed Agents session with nobody watching**

A nightly job has no person to approve a tool call, yet the agent's calls can still pause. In Claude Managed Agents, a call stops for the developer's decision under the permission policy `always_ask`, and also under `auto` when there is no determination. The session then holds until the client sends a tool confirmation event. Allowing or denying is your logic: you ask a person or apply a rule of your own, and an unattended run should deny.

1. Build the value that marks a paused call: `Optional.of(BetaManagedAgentsAgentEvaluatedPermission.ASK)`. The enum lives in `com.anthropic.models.beta.sessions.events`.
2. Compare it with `call.evaluatedPermission()` through `equals`, on agent tool-use events and on MCP tool-use events alike. Each paused call needs its own confirmation.
3. Send a `BetaManagedAgentsUserToolConfirmationEventParams` whose `toolUseId` is the event's `call.id()` and whose result is `Result.DENY`. The other choice, `Result.ALLOW`, is for calls that were approved.

```java
var ask = Optional.of(BetaManagedAgentsAgentEvaluatedPermission.ASK);

java.util.function.Consumer<String> deny = toolUseId ->
    client.beta().sessions().events().send(session.id(), EventSendParams.builder()
        .addEvent(BetaManagedAgentsUserToolConfirmationEventParams.builder()
            .toolUseId(toolUseId)
            .result(BetaManagedAgentsUserToolConfirmationEventParams.Result.DENY)
            .build())
        .build());

// inside the event loop
if (event.isAgentToolUse()) {
    var call = event.asAgentToolUse();
    System.out.println("[Using tool: " + call.name() + "]");
    if (call.evaluatedPermission().equals(ask)) deny.accept(call.id());
} else if (event.isAgentMcpToolUse()) {
    var call = event.asAgentMcpToolUse();
    if (call.evaluatedPermission().equals(ask)) deny.accept(call.id());
}
```

The agent tool-use event also supplies `name()`, which the job prints so that its log records which tool the agent tried to use.